# How to install the cwc-long-running-agents examples in a Claude Code project

The anthropics/cwc-long-running-agents repository offers hooks and an evaluator subagent for long-running Claude agents. Its README describes them as example ingredients from an unmaintained event demo, not a turnkey harness. Each primitive stands alone with no dependency on the others, so a developer can copy only the pieces that fit. The steps below install all of the examples at once.

**1. Copy the configuration and make the hook scripts executable.**

```bash
cp -r claude-code-config/.claude /path/to/your/project/
chmod +x /path/to/your/project/.claude/hooks/*.sh
```

**2. Create the results file.** The repository's Default-FAIL contract, which starts every criterion as failing, tracks each feature as a row in a `test-results.json` file. The developer creates this file in the project, in this starting form:

```json
{ "feature-1": { "passes": false }, "feature-2": { "passes": false } }
```

**3. Set `RESULTS_FILE`.** It has to point at the project's actual results file before the hooks are relied on.

**4. Adjust the evidence-file pattern in `track-read.sh`.** This pattern determines which files count as evidence that a feature works.

**5. Launch from the right place.** Run `claude` from the directory that contains `.claude/`. Hooks are not loaded when Claude Code is launched from a subdirectory.

Steps 3 through 5 are the adaptations the README asks for before a developer relies on the copied examples, whether the developer ran the commands by hand or had Claude copy the directory.